**`Subprocess initialization did not complete within 60000ms — check authentication and network connectivity`**

This wording of the Claude Code startup timeout belongs to older launchers: VS Code extension versions before v2.1.304 and TypeScript Agent SDK versions before v0.3.304, using the default limit. In those versions, all time spent running hooks counted toward the limit for Claude Code to report that it was ready. Anyone who sees this exact text should update the extension or the SDK.